**`top_k` availability on Claude API version `2023-06-01`**

`top_k` is a sampling parameter with narrow support in the Claude API. On version `2023-06-01`, it takes a value of 0 or more on four models: Claude Opus 4.6, Claude Sonnet 4.6, Claude Opus 4.5 and Claude Haiku 4.5. Those models accept it only when thinking is off, and they return a 400 error for it when thinking is on. Claude 4.7 and later models and Claude Mythos Preview have no valid `top_k` value at all.